**I'm new to the Claude API and trying it out in C# on my laptop. Do I paste my API key into the code where I create the client?**

No, keep the key out of your code. The Anthropic C# SDK finds credentials on its own when you use the default constructor:

```csharp
using Anthropic;

AnthropicClient client = new();
```

Built this way, `AnthropicClient` resolves credentials from the environment. It can use the `ANTHROPIC_API_KEY` variable, the `ANTHROPIC_AUTH_TOKEN` variable, or a profile created by `ant auth login`. For local development this no-argument form is the preferred setup, so provide one of those three and leave the constructor empty.